New hires at a bike-share company read an internal wiki page that lists, for each Claude feature in the rider-support bot, the endpoint involved and its data handling status. The bot runs Claude Opus 4.8 on the Claude API and has just gained a way to announce a station outage partway through a chat, and its wiki row is still blank.

That capability is the mid-conversation system message, a `role: "system"` entry appended to `messages` that acts as a system instruction while preserving the cached prefix. The row can be filled in as follows:

| Item | Value |
| --- | --- |
| Applicable endpoint | `/v1/messages` with `role: "system"` messages |
| HIPAA | Eligible |
| Zero data retention | Eligible, with restrictions that apply to Covered Models |

Both statuses are stated for that endpoint and request shape. The Covered Models restriction is attached to the zero data retention status.